Bulk Email Operation is a common pattern in the action-creator skill of the email-agent demo in Anthropic's claude-agent-sdk-demos repository. Its flow for a one-click action is to search emails, filter them, apply an operation to each one, and return a count. The skill's example finds messages with `context.emailAPI.searchWithGmailQuery(query)`, archives each by its `messageId`, and reports how many were archived.

```typescript
const emails = await context.emailAPI.searchWithGmailQuery(query);
for (const email of emails) {
  await context.archiveEmail(email.messageId);
}
return { success: true, message: `Archived ${emails.length} emails` };
```